**The LlamaIndex `Settings` object in the Claude Cookbook RAG notebook**

`Settings`, imported from `llama_index.core`, is where the Claude Cookbook notebook "RAG pipeline with LlamaIndex" (Python, March 1, 2024) registers its configuration. Three attributes are assigned: `Settings.llm` receives the Claude Opus 5.5 LLM object, `Settings.embed_model` receives the Hugging Face embedding model, and `Settings.chunk_size` is set to 512.

```python
from llama_index.embeddings.huggingface import HuggingFaceEmbedding
from llama_index.llms.anthropic import Anthropic
from llama_index.core import Settings

llm = Anthropic(model="claude-opus-5-5")
embed_model = HuggingFaceEmbedding(model_name="BAAI/bge-base-en-v1.5")

Settings.llm = llm
Settings.embed_model = embed_model
Settings.chunk_size = 512
```